Git repository support on a self-hosted Claude Managed Agents server comes with protocol, URL and token limits. The server doesn't support SSH or Git LFS, and it refuses redirects, such as the one for a renamed repository. A repository URL has one owner and one repository name, which rules out repositories in a GitLab subgroup. The Git host must accept the token as the password of HTTP Basic authentication, under the username `x-access-token`.